**Breaking changes from Claude Mythos 5 to Claude Mythos 5.2**

Claude Mythos 5.2, available to verified organizations, brings four breaking changes for Messages API code coming from Claude Mythos 5. Forced `tool_choice` (`any` or `tool`) returns a 400 error. Editing earlier turns invalidates `thinking` blocks. The `computer_toolset_20260801` toolset replaces `computer_20251124`, which returns a 400 error everywhere except Amazon Bedrock. With the beta advisor tool, the advisor must be `claude-fable-5-2` or `claude-mythos-5-2`. The same four changes apply when moving from Claude Fable 5 to Claude Fable 5.2.